Step 4 of `/legal-clinic:client-intake`, a skill in the legal-clinic plugin of Anthropic's claude-for-legal repository, is the conflict check. Claude is told to follow whatever process the clinic's CLAUDE.md configuration file describes and to cover three things at minimum. The first is opposing party names: does the clinic represent them now, or has it before? The second is related parties with whom the student or clinic might have a conflict. The third is positional conflicts, meaning the case asks for something that would hurt another clinic client. Conflicts are flagged for professor review, and the skill does not resolve them.